# Design note: a settings report built on List Slack Workspaces

**Goal.** Produce a table that shows, for each set-up Claude Tag Slack workspace the organization owns, every setting's value beside the level it comes from. The data comes from the beta Claude API method `GET /v1/organizations/claude_tag/slack_workspaces`.

**One loop over six keys.** A workspace's `settings` (the values) and `sources` (their origins) share the keys `enabled`, `environment_id`, `guest_policy`, `instructions`, `model` and `reply_mode`. The report walks that list once and looks each key up in both objects.

**Value column.** The values differ in kind, so the formatter has three cases. It prints `enabled` as a boolean and prints `environment_id`, `instructions` and `model` as strings. For `guest_policy` and `reply_mode` it prints the inner `type`, since these arrive as objects such as `{"type": "allow"}` and `{"type": "automatic"}`.

**Origin column.** A source object names a settings level in its `type`. Its placement depends on the key, as this excerpt with placeholder identifiers shows:

```json
"sources": {
  "model": { "slack_channel_id": "slack_channel_id", "type": "slack_channel" },
  "instructions": [
    { "slack_channel_id": "slack_channel_id", "type": "slack_channel" }
  ]
}
```

The code treats `sources.instructions` as an array, which is empty when no level contributes text. It treats the other five as a single object that may be null.

**Failure handling.** If a call fails with 403, the report logs `error.details.error_code` from the response body, because the method's four specific codes all share that status. A fallback branch covers the general HTTP errors, which this method can return like any other in the Claude API.